**Q: A colleague told me the scopes for sharing a Zoom whiteboard and managing its collaborators only exist in admin form. Is that how they're documented?**

Your colleague's description matches the granular OAuth scopes reference in the Zoom plugin, part of Anthropic's knowledge-work-plugins repository. It lists the four Whiteboard collaborator endpoints with `:admin` scopes only:

- Share a whiteboard to new users or team chat channels: `whiteboard:write:collaborator:admin`
- Update whiteboard collaborators: `whiteboard:update:collaborator:admin`
- Get collaborators of a whiteboard: `whiteboard:read:list_collaborators:admin`
- Remove the collaborator from a whiteboard: `whiteboard:delete:collaborator:admin`

Sharing falls under the `write` action on `collaborator`, and that one scope is listed for sharing to users and to team chat channels alike.